**Decision Guide: Does Gainsight (Customer Communities) Match a Community Manager's Work?**

The questions below set a community manager's situation against what the Claude marketplace listing for Gainsight (Customer Communities) says about the plugin.

**Is there a Gainsight Customer Community to connect?**
The plugin is the Gainsight Community MCP, and its job is to connect a Gainsight Customer Community to Claude. Once the two are linked, insights about that community can be requested in natural language. The plugin appears in the marketplace on claude.com, where its page offers an "Add to Claude" link.

**Is the person a community manager who prefers asking to clicking through dashboards?**
That is the reader the listing addresses. It describes the plugin as purpose-built for community managers who would rather put a question to their AI than navigate multiple dashboards.

**Does the work currently wait on a custom export?**
According to the listing, three tasks can be done without waiting for one: reviewing moderation queues, browsing leaderboards and auditing the structure of the community.

**Which administrative tools are on offer?**
Four tools carry the `admin_` prefix:

- `admin_community_structure`
- `admin_moderation_overview`
- `admin_recognition_overview`
- `admin_user_overview`

A community manager who has a Gainsight Customer Community, who would rather ask than work through several dashboards, and who reviews moderation queues, leaderboards or community structure fits the case that the listing describes.